**Questions and answers: can my Claude model use structured outputs?**

*What do structured outputs add to a Claude API request?*
They tie the result to a JSON schema that you supply, and a response that finishes normally is valid, parseable JSON. There is no tool called "structured outputs" to declare. The capability extends the Messages API in one or both of two places: the format of the response and the validation of tool parameters.

*Which settings turn them on?*
JSON outputs use `output_config.format` and govern the format of Claude's reply. Strict tool use sets `strict: true` and keeps a tool's inputs within that tool's schema.

*Which models support them?*

| Family | Versions |
|---|---|
| Claude Fable | 5, 5.1, 5.2 |
| Claude Mythos | 5, 5.1, 5.2 |
| Claude Opus | 5.6, 5.5, 5, 4.8 |
| Claude Sonnet | 5.6, 5.5, 5 |
| Claude Haiku | 5.5, 4.5 |

*My application still runs on Claude Sonnet 4.6. Do I need to upgrade first?*
No. Four earlier models also support structured outputs: Claude Opus 4.7, Claude Opus 4.6, Claude Sonnet 4.6 and Claude Opus 4.5.

*Claude Fable 5.1 is in the table. Is it available in every organization?*
Not in a CMEK organization. There, Claude Fable and Claude Mythos models have neither JSON outputs nor strict tool use.

*What should a CMEK organization do on those models?*
Send the request without `strict` and without `output_config.format`, then validate the returned output in your own code.